**Choosing safe names for saved agent output**

Keeping the original names seemed friendly, so the developer of a comic-script formatter planned to save each file that the agent produced under the name reported for it. That plan needs to change.

In Claude Managed Agents (beta), the `filename` of a file listed for a session is untrusted and must not be used as a filesystem path. A safe TypeScript pattern creates one directory per session, names each saved file by its ID, and uses `f.filename` only in a log message.

```typescript
import fs from "fs";

const outDir = `session_files/${session.id}`;
fs.mkdirSync(outDir, { recursive: true });

const files = await client.beta.files.list({
  scope_id: session.id,
  betas: ["managed-agents-2026-04-01"],
});
for (const f of files.data) {
  if (!f.downloadable) continue;
  const resp = await client.beta.files.download(f.id);
  const outPath = `${outDir}/${f.id}`;
  fs.writeFileSync(outPath, Buffer.from(await resp.arrayBuffer()));
  console.log(`Saved ${f.filename} to ${outPath}`);
}
```

The log line still links each reported name to its saved location.